"I could open it yesterday," a client tells the agency's account director about a campaign plan shared as a Claude artifact. The director asks the admin whether someone on staff took the access away. The Compliance API activity feed, `GET /v1/compliance/activities`, shows such withdrawals as `claude_artifact_invite_revoked` activities. One is recorded when a member withdraws an artifact invitation for a person outside the organization, which removes whatever access that invitation had given. It sits in the artifact owner's organization, and the actor is the member who withdrew it.

The admin filters with `activity_types[]=claude_artifact_invite_revoked`. The `role` field tells which access level the invitation had granted, such as `reader`. When `invitee_user_id` is present, it identifies the outside account that had accepted; its absence means the invitation was pulled before anyone accepted it.